The `### ERP scope` heading in the profile is where Claude for Manufacturing's `supplier-quote-request` skill learns how revision is stored on the item master of the ERP (enterprise resource planning) system. It can give one of three answers: a named field, the item-ID suffix together with its pattern, or not in the ERP. The location is never inferred. When no setting exists, the skill tells Claude to say that the ERP's revision location is not set and that the check could not use the ERP.